**Briefing: eli5 and the community marketplace that holds it**

*What eli5 does.* A person who knows nothing about a topic is the audience for eli5, a community-contributed plugin. Given any subject, it explains the matter "like I'm 5." The explanation arrives as an HTML artifact in which the pictures are big and the words are very few.

*How a request looks.* The user writes `/eli5` and follows it with the subject. Entering `/eli5 how does DNS work`, for instance, asks the plugin for a beginner's explanation of DNS.

*Where it lives.* The plugin's files are in anthropics/claude-plugins-community, a GitHub repository of community-contributed plugins for Claude Cowork and Claude Code. The repository is a read-only mirror of the community plugin marketplace. Its `.claude-plugin/marketplace.json` file is the list of community plugins available to install, and it is synced nightly from Anthropic's internal review pipeline.

*How plugins reach that list.* According to the repository's README, every plugin listed in the marketplace was submitted via claude.ai, passed automated security scanning, and was approved for distribution. Submissions go through clau.de/plugin-directory-submission. Pull requests opened directly against the repository are closed automatically, because all changes flow from the internal review pipeline.

*Status warning.* The repository that holds eli5 is deprecated and will be archived and then deleted. Plugins installed from this marketplace may stop loading. The README asks users to find plugins at claude.ai/plugins and to install them again from there.